**`context.route` needs companions for WebSockets, redirects and service workers**

`context.route`, Playwright's request hook, misses some traffic when used in a driver for the browser toolset (beta, Python and TypeScript SDKs). Block service workers, and check WebSocket handshakes and redirect hops using a hook that can see them. Anthropic's example `is_allowed()` (TypeScript: `isAllowed()`) accepts `about:blank` and listed hosts over `http` or `https`, so it rejects both WebSocket schemes. Convert the scheme first, shown here in Python:

```python
def websocket_allowed(url: str) -> bool:
    if url.startswith("ws://"):
        url = "http://" + url[len("ws://"):]
    elif url.startswith("wss://"):
        url = "https://" + url[len("wss://"):]
    return is_allowed(url)  # the URL policy's own check
```